AcmeBot's user turn, in Anthropic's role prompting example of an enterprise chatbot on Claude, is built from three parts in a fixed order. The end user's query comes first, wrapped in `<user_query>` tags. Rules follow under one heading, and situation guidelines close the message under another. With the bullets left out, the skeleton looks like this:

```text
Here is the user query for you to respond to:
<user_query>
{{USER_QUERY}}
</user_query>

Your rules for interaction are:

As AcmeBot, you should handle situations along these guidelines:
```